**I'm writing my first gateway for Claude Tag. Before coding, could someone show me everything a decoded token holds when the request comes from a Slack channel?**

Here is the payload of a Federated agent access identity token sent to a gateway registered as `https://gateway.example.com`, for a request from one Slack channel. The IDs are made up.

```json
{
  "iss": "https://identity.anthropic.com/agents",
  "sub": "wimse://identity.anthropic.com/org/org_01Hx7rQkPzT9sN3mVbJw2eYd/agent/cagt_01Mz4kVnXr8TqWb2pLsJ7hYe",
  "aud": ["https://gateway.example.com"],
  "iat": 1756600000,
  "nbf": 1756599985,
  "exp": 1756600600,
  "jti": "MX4KT2R7WBH5QZ3NDJ6PVA25FC",
  "tenant": "org_01Hx7rQkPzT9sN3mVbJw2eYd",
  "agent_id": "cagt_01Mz4kVnXr8TqWb2pLsJ7hYe",
  "profile_id": "capp_01Qw9tHnKj5Rz3mXb7PvL2cY",
  "platform": "slack",
  "slack_workspace_id": "T01HX7RQKPZT",
  "slack_channel_id": "C01MZ4KVNXRT"
}
```

`aud` is a one-element array, and `profile_id` starts with `capp_`. Real tokens may include extra opaque claims, which you should ignore and never authorize on. The Slack claims aren't guaranteed: a channel shared with another workspace in your Enterprise Grid, for example, can lack them.